**Q: I've automated creating Git worktrees with a Claude Code slash command. What should the matching merge command tell Claude to do?**

Add a second custom command, such as `merge_worktree.md` in `.claude/commands`, and have it lay out five steps:

```
Merge the $ARGUMENTS worktree in .trees/$ARGUMENTS:
1. Change into the worktree directory.
2. Examine the latest commit.
3. Change back to the root directory.
4. Merge the worktree branch.
5. Handle any merge conflicts. Use "git status" to list them.
```

`$ARGUMENTS` is replaced with whatever you pass to the command, here the worktree's name. Run it when the feature is complete and committed, and Claude Code carries out the merge and handles conflicts automatically.